The formal vote of a Model Context Protocol (MCP) working group has a quorum of 50% of active WG Members, the group's tier of sustained contributors. Routine matters pass by simple majority, and scope changes pass by a two-thirds majority. Feedback from Core Maintainers is advisory unless it is explicitly stated as binding. Every vote is documented with its rationale.